The prerequisites of Anthropic's "Build an async tool loop" tutorial, which writes a Claude Messages API loop for slow background tools, come to three items. The first is the latest version of the SDK. The second is a credential that the SDK can find, and signing in with the CLI supplies one on your own computer, though other kinds of credentials exist too. The third applies only to the C# program, which needs .NET 9 or later.